`$client->messages->batches->retrieve()` in the Claude API PHP SDK takes the ID of a Message Batch, a group of message requests submitted together, and is the call used for polling. Code invokes it repeatedly with `$batch->id` and compares `processingStatus` against the string `'ended'`. Once the two match, the batch has finished and polling stops.

```php
do {
    // pause between polls
    $current = $client->messages->batches->retrieve($batch->id);
} while ($current->processingStatus !== 'ended');
```